An Anthropic client SDK arrives with three things built in: streaming, retries and error handling. Anthropic offers these SDKs for Claude Platform in many popular languages, among them Python, TypeScript, C#, Go, Java, PHP, Ruby and Rust. The Rust SDK is in beta. A project written in any of these languages can install the matching SDK to call Claude models.